Error `0x80073CFF` while provisioning the Claude Desktop on third-party (3P) `.msix` package is a cue to check whether Windows permits trusted app packages from outside the Microsoft Store. Turning on Developer Mode is unnecessary. The setting to inspect is `ApplicationManagement/AllowAllTrustedApps`, shown as **Allow all trusted apps to install**. Where the organization's security baseline configures that policy, its value should be set to enabled.